A graduate student named Tomás has his thesis notes in Claude Docs, with one part per chapter and smaller parts nested inside. He opened the chapter list from the button at the start of the toolbar and isn't sure which keys work there.

That button is the doc tabs button, and the list it opens holds the doc's tabs, called doc tabs. The Down arrow and Up arrow move to the next or previous doc tab or heading. Home jumps to the first item and End to the last. The Right arrow shows the rows under a doc tab, meaning its subtabs and any headings listed under the doc tab he's on, and the Left arrow hides them.

Return (Enter on Windows) or Space opens the doc tab and moves him into it, or moves him to a heading in the text. Escape closes the list.